# Decision guide: which signal to trust when comparing MCP SDKs

A developer who is choosing a Model Context Protocol (MCP) SDK may see a supported version, a feature grid or a tier. SEP-1730 (SDKs Tiering System, created 2025-10-29) explained what each one conveys. It is a Final, historical proposal, so current requirements come from the MCP specification and its changelog.

**If an SDK lists only the latest MCP version it supports:** do not read that as production readiness. Support for the version may be partial, for example everything except OAuth. The listing is also silent on maintenance commitment, issue response times, security patch timelines and dependency update policies. SEP-1730 rejected this approach for those reasons.

**If an SDK shows only a feature matrix:** it still leaves out maintenance commitment, quality standards and support expectations. The proposal rejected this too, and built tiers to join feature support with quality guarantees.

**If an SDK has a tier:** the proposal's requirements matrix computed it from conformance test results for protocol features, GitHub support stats, and self-reported documentation quality. In its example, 100% conformance, 5 days and good documentation produced Tier 1. A combination of 85%, 10 days and good documentation produced Tier 2, while 60%, 100 days and minimal documentation produced Tier 3.

**If the speed of security fixes decides the choice:** the requirement to address security issues within 7 days applied to Tier 1 SDKs. All tiers were encouraged to follow security best practices, and security validation was part of the conformance tests.